Moving upload code from synchronous Python to `asyncio` leaves the upload arguments untouched, because both clients in the Anthropic Python SDK expose an identical file upload interface. Does the developer have to arrange an asynchronous read of a file on disk? Not when passing a `PathLike` instance: `AsyncAnthropic` then reads the contents asynchronously on its own.

```python
import asyncio
from pathlib import Path
from anthropic import AsyncAnthropic


async def upload_both() -> None:
    client = AsyncAnthropic()
    await client.files.upload(file=Path("/path/to/file"))  # read asynchronously
    await client.files.upload(file=("file.txt", b"my bytes", "text/plain"))


asyncio.run(upload_both())
```